**Does Claude Haiku 5.5 have one flat price?**

*Haiku 5.5 is $0.10 in, $0.50 out. Same for huge contracts?*

No. Claude Haiku 5.5 has two sets of prices, and the length of the prompt determines which one you pay.

| Prompt length | Input, per million tokens | Output, per million tokens |
| --- | --- | --- |
| 100,000 tokens or fewer | $0.10 USD | $0.50 USD |
| Over 100,000 tokens | $0.50 USD | $2.50 USD |

The second row holds what Anthropic calls the long-prompt prices. Both rates change: once the prompt passes 100,000 tokens, output is billed at the higher rate along with input. A prompt of exactly 100,000 tokens still gets the lower prices. Long legal documents can cross the line, as a 300,000-character sublease agreement comes to an estimated 108,000 input tokens.